An unset `prefix_mismatch_behavior` leaves the outcome of an edited history uncertain on most Claude models. The field sets what happens when preserved thinking detects that the conversation before a `thinking` block has changed, and a request without it might or might not get the 400. Five models are exceptions to that uncertainty: Claude Opus 5.6, Claude Sonnet 5.6, Claude Fable 5.2, Claude Mythos 5.2 and Claude Mythos 5.1. Bedrock and Vertex add a rule based on when an account or project first used Claude there.